The custom-connector skill in the Claude for Manufacturing plugin gets the plugin talking to a manufacturing system that has no vendor MCP, that is, no Model Context Protocol connection from the system's vendor. It works down a seven-tier access ladder in order. The first four tiers are vendor MCP, community MCP, a scoped API wrapper and a read-only database view.